**Q: I set `MCP_PROTOCOL_NEGOTIATION=auto` in Claude Code, yet my upgraded MCP server still uses the old handshake. I also have `MCP_SDK_GENERATION=v1` exported. Are they related?**

They are. In Claude Code v2.1.323 or later, `MCP_SDK_GENERATION=v1` runs the v2 Model Context Protocol (MCP) client runtime in compatibility mode, and in that mode every server connects with the handshake that predates protocol revision 2026-07-28. The value of `MCP_PROTOCOL_NEGOTIATION` makes no difference there, so `auto` has no effect. Compatibility mode also means that tool calls don't become MCP tasks.

Remove `MCP_SDK_GENERATION=v1` if your servers work without it. That is worth doing anyway, because compatibility mode weakens OAuth sign-in checks and can let credentials cross the network unencrypted.